An agent in a self-hosted Claude Managed Agents session can edit a memory file under `/mnt/memory/` with `bash` and see the edit in its subsequent tool calls, even though the edit is never uploaded to the hosted store. The modified local copy stays visible within that session until that memory is next changed in the store. This is how a `read_only` memory store behaves in a self-hosted sandbox: the protection covers upload only.